**My source files are bigger than Claude's context window, so I assume contextual retrieval is off the table for me?**

You can still use it. Contextual retrieval normally sends Claude a chunk plus the full source document so that Claude can write a snippet situating the chunk. Documents too large to fit in the context window are a common problem, and the fix is to send a reduced set of context in place of the whole text. Include two things: a few chunks from the beginning of the document, which often hold summaries or abstracts, and the chunks that come directly before the one you are contextualizing. The rest of the process, combining Claude's snippet with the chunk and indexing the result, stays the same.